`repl` is a tool that shows up in Claude Managed Agents logs even though nobody enabled it, as the `skill.md` of the Chat SDK × Managed Agents quickstart explains. It is the toolset's built-in programmatic tool calling. The agent writes short scripts that compose the tools that were enabled, for example `await web_search(...)` in a loop, and those scripts execute in the same session sandbox. It cannot be configured on its own. The per-tool `configs` names are `bash, edit, glob, grep, read, web_fetch, web_search, write`.